Blocks called `mcp_tool_listing` are part of assistant messages under beta `mcp-client-2026-09-15`, which pins a remote server's tool list for Claude's MCP connector on the Claude API and Claude Models on Google Cloud (Anthropic managed). They call for opposite handling in two places. Code that reads `content[0]` of a message has to skip them. Code that builds later requests has to keep them, passing each assistant message back unchanged.